`openssl verify` is the check that gates a Docker Compose replacement of the certificate authority (CA) that setup created for a Claude Enterprise MCP tunnel. Run in the install's deployment directory after setup, it confirms that the stored CA, `data/ca.crt`, signed the stored server certificate, `data/tls.crt`.

```bash
sudo openssl verify -no-CApath -no-CAstore -CAfile data/ca.crt data/tls.crt
```

Continue the replacement only if the command prints `OK`. With any other result, revoke nothing.